`my-claude-deployment` is an example of a custom deployment name for Claude in Microsoft Foundry, and a request reaches that deployment by sending the name in its `model` parameter. Because names identify deployments, you can deploy the same Claude model more than once under different names and manage a separate configuration or rate limit for each. In Python, with `client` as an `AnthropicFoundry` instance:

```python
message = client.messages.create(
    model="my-claude-deployment",
    max_tokens=1024,
    messages=[{"role": "user", "content": "Hello!"}],
)
```